**Recipe 00: The One-Liner Research Agent**

"The One-Liner Research Agent" is recipe 00 of the Claude Agent SDK recipes in Anthropic's claude-cookbooks repository. It builds a research agent in a few lines of code, and its companion code is in `research_agent/`. The key concepts are basic agent loops with `query()` and async iteration, the WebSearch tool for autonomous research, multimodal capabilities with the Read tool, conversation context management with `ClaudeSDKClient`, and system prompts for agent specialization.